**Is OpenTelemetry export an Enterprise-only feature of Claude Code?**

*I assumed telemetry export needed the top plan. We have three founders on Max and want custom metrics.*

That assumption is wrong. OpenTelemetry export from Claude Code works on any plan, Max included. This makes it a way to track subscription-plan usage, which the Claude Code Analytics API omits because such usage is attributed to the user's claude.ai organization. The other two options for subscription usage are restricted: the Claude Enterprise Analytics API is for Claude Enterprise only, and the Analytics dashboard in claude.ai covers Team and Enterprise.

The OpenTelemetry integration is also the one to consider for real-time monitoring, custom metrics, and alerting, since the Claude Code Analytics API serves daily aggregates only. Start at https://code.claude.com/docs/en/monitoring-usage.